**I've heard GC AI is built on Claude. Is that right, and if so, what does Claude do inside it?**

That's correct. GC AI, a platform for in-house legal teams, builds on the Claude Platform, and Claude powers the intelligence layer within GC AI's proprietary legal workflows. Claude works inside a structure that GC AI supplies. The workflows bring together three ingredients: company-specific playbooks, the legal department's institutional knowledge, and a privileged setup made for in-house teams. From that combination, according to Anthropic's case study on the company, the workflows generate research, contract summaries, issue spotting, and draft responses to internal legal questions.